Promptfoo is the tool used by the evaluation scripts of "Classification with Claude," a guide in Anthropic's claude-cookbooks GitHub repository about using Claude for classification tasks. Those scripts live in the `evaluation/` directory of the guide's folder, `capabilities/classification/`. The folder's README points readers to `evaluation/README.md` for the evaluation instructions.